**I remember Claude Code 2.1.288 fixing things so that old conversations kept their thinking on resume. So my conversation from 2.1.286 is safe to resume on the newer versions, right?**

Not in that respect, once you are on Claude Code 2.1.318. Your memory of the fix is accurate: 2.1.288 kept the model's earlier thinking when resuming a conversation started on 2.1.286 or earlier. Version 2.1.318 removed that fix. As a result, the earlier thinking can now be dropped when you resume such a conversation. The removal concerns conversations started on 2.1.286 or earlier, which includes yours, and the changelog says the thinking "can now be dropped", not that it always is.